The row set in an effective organization settings response from Anthropic's Compliance API varies from one organization to the next. A setting is omitted when the organization's administrators are unable to change it, which happens if Anthropic policy controls the setting or if the setting is not available to that organization. Client code should avoid hard-coding an expected list of rows, and it should read a missing row as "not controllable by this organization's administrators" and never as "off".